Aisha manages a dog grooming and boarding business, and her days fill up fast. She would like time reserved for sales calls but does not want appointments appearing on her schedule that she never agreed to.

The `call-list` skill in Anthropic's Small Business plugin offers to block 20 minutes on the owner's calendar for each lead on the list, on the target date. It shows the proposed entries first, in this form:

```
{time slot} — Call: {Contact Name} ({Company})
```

Claude then waits for the owner to confirm which calls to block before creating any calendar events. If Aisha is shown five proposed slots and confirms three, those three are the ones that get created.